Halfway through refactoring a billing module, Priya's Claude Code session stops answering and prints a lowercase line:

```text
spend limit reached · resets Nov 30, 4pm (America/Los_Angeles)
```

She wonders whether she needs to change something in her own account. This message comes from a different place. Her company connects Claude Code through a Claude apps gateway, and the gateway's operator has set a spend cap, which she has now reached. The gateway blocks her requests until one of two things happens: the operator raises the cap, or the cap resets. The reset applies only when the cap is above $0, so a $0 cap keeps blocking requests until the operator raises it. Priya's message names a reset time, so she can wait until 4pm Los Angeles time on November 30 or ask the operator for more room.